**`API Error: 400 ... This organization has been disabled.`**

Claude Code shows this message when the API rejects a credential that belongs to a disabled organization:

```text
API Error: 400 ... This organization has been disabled.
```

Run `/status` in a session to see which credential is in use, such as a saved login or an `apiKeyHelper` key, and then replace it. When the credential is a saved login, sign in with a different account or contact support.